**Q: Quick check: does the Claude Security plugin's `install-cli` skill set `disable-model-invocation`?**

It does, and the value is `true`. The `install-cli` skill belongs to the Claude Security plugin for Claude Code, in the GitHub repository anthropics/claude-plugins-official. The setting appears in the front matter, the block between `---` lines at the top of the skill's SKILL.md file:

```yaml
---
name: install-cli
description: "Write the claude-security command to ~/.local/bin, to run a scan by name from your shell."
disable-model-invocation: true
---
```

That block has three fields in total: the skill's `name`, its `description`, and `disable-model-invocation: true`. The file lives at `plugins/claude-security/skills/install-cli/SKILL.md` in the repository.